Robin (Workplace) is the integration that connects Claude to the Robin workplace platform, and it supports two kinds of desk search. Claude can find a free desk on any floor for a day or for a time window, with an optional filter on amenities. Claude can also check whether specific desks can be booked, and when one cannot, it gives the policy reason.